# How to write the explanation step of tres-tx-story

The `tres-tx-story` skill in the TRES Finance plugin for Claude Code ends with prose. Once the flow diagram of a blockchain transaction is drawn, Claude is told to add an explanation of 3–6 sentences in simple, non-technical language.

**Cover four points.** State the core action, such as a swap, transfer, deposit or stake. Name the wallets and contracts involved in plain terms. Say which assets changed hands and in what direction. Finish with the net result, meaning what the organization's wallets ended up with or paid out.

**Write for the intended reader.** The skill imagines someone who understands crypto but not accounting. Terms like "balanceFactor", "sub-transaction" and "FIFO" are to be avoided. Everyday wording takes their place: "sent", "received", "paid as gas", "swapped X for Y".

**Follow the model answer.** The skill supplies this example:

> This was a token swap on Uniswap. Your wallet (Main Treasury) sent 1,000 USDC to the Uniswap V3 router contract, which in turn sent back 0.412 ETH (worth ~$1,020). You also paid 0.003 ETH (~$7.40) in gas fees to the Ethereum network. Net result: you traded stablecoins for ETH at roughly $2,476 per ETH.

**Account for incomplete data.** That example relies on dollar values and on recorded movements, and either can be absent. If fiat values are missing, the skill has Claude present amounts without USD and add the note "USD value unavailable for some assets." If the transaction has no children, the records of individual token movements, Claude shows only the widget's header and notes "No asset movements recorded — the tx may be a failed or contract-only interaction."